A birdwatching app answers questions such as "what warbler did I just hear?" through an agent on Claude Managed Agents. Its developer has been pasting a list of preferred field guide sites into the system prompt and trimming long pages by hand.

The agent's configuration has a place for both jobs. With the beta header `managed-agents-2026-04-01`, the agent toolset (type `agent_toolset_20260401`) has a `configs` array, and its `web_search` and `web_fetch` entries accept a domain list that controls which sites each tool can reach. The same entries hold `max_content_tokens`, which caps fetched content for `web_fetch`, and `user_location`, which localizes `web_search` results.

```python
tools=[
    {
        "type": "agent_toolset_20260401",
        "configs": [
            {"name": "web_search", "allowed_domains": ["birds.example.org"]},
            {
                "name": "web_fetch",
                "allowed_domains": ["birds.example.org"],
                "max_content_tokens": 50_000,
            },
        ],
    }
]
```

This Python fragment is the `tools` argument of `client.beta.agents.create`.